**Connector delivery to self-hosted sessions**

Connector delivery, when enabled for your organization, is how connectors configured on claude.ai reach sessions in a Claude Code self-hosted environment (public beta, Team and Enterprise plans). Anthropic's control plane sends them to interactively created sessions as server-provided MCP configuration, routed through `api.anthropic.com`. Delivery is server-driven: the OAuth token of the child Claude Code process has no scope for fetching connectors, so the child doesn't try. Programmatically created sessions, such as CLI dispatches, receive no connectors and need MCP servers from another source.